Before the agent can be @mentioned in an issue, a Linear workspace has to install the Linear × Claude Managed Agents bridge. With the server running through `bun run dev`, the developer opens the bridge's public URL at `/oauth/authorize` and approves the install. Ownership of the bridge then belongs to that workspace, whose name and organization ID appear in the log line `[oauth] installed in "<name>" (<org-id>)`. To pin the bridge to that workspace, the organization ID is added to `LINEAR_ALLOWED_ORG_IDS`.